**Q: We've shipped a few Zoom Video SDK builds, and today a join attempt returned "Auth failed". My read is that this points at our SDK Key or Secret. Is that right?**

Yes. According to the Video SDK troubleshooting reference in the Zoom plugin, a partner-built Claude plugin in the anthropics/knowledge-work-plugins repository, the possible cause of "Auth failed" when joining a session is invalid SDK credentials, and the solution is to check the SDK Key and Secret. The reference calls this a possible cause rather than a certain one. It gives other remedies for the neighbouring join errors: regenerating the signature server-side for "Invalid signature", and verifying that the topic matches exactly for "Session not found".